`AuthServiceEventListener`, a C++ template in the Windows Meeting SDK reference of the partner-built Zoom plugin (Anthropic's knowledge-work-plugins repository), has a constructor that accepts a function pointer of the form `void (*onComplete)()` and keeps it in the member `onAuthComplete`. The handler `onAuthenticationReturn(AuthResult ret)` invokes that pointer only under two conditions: the result is `AUTHRET_SUCCESS`, and the pointer is not null.

```cpp
AuthServiceEventListener::AuthServiceEventListener(void (*onComplete)()) 
    : onAuthComplete(onComplete) {}
```

```cpp
    case AUTHRET_SUCCESS:
        std::cout << "Authentication successful" << std::endl;
        if (onAuthComplete) onAuthComplete();
        break;
```